`schwab-as-list-account-owners` is the tool that Anthropic's Claude for Financial Advisors plugin tells Claude to use for finding a household's accounts at the custodian Schwab. Claude is to search it by each household member's name. The tool gives each person's `role` on the account, and that value tells an owner apart from someone who only has authority over the account. The plugin's Schwab read rules also have Claude return each account holder with the role that Schwab gives.